**Q: My team has a script that spins up a fresh dev machine and prints its hostname. Can Claude Desktop use that instead of me typing a fixed SSH host each time?**

Yes. The `sshHostCommands` setting adds entries to Claude Desktop's environment selector whose SSH host is supplied by a command. When you create the connection, or create another machine for it, Desktop executes the entry's command locally on your computer. It then opens an SSH connection to whatever host the command prints.

This differs from `sshConfigs`, where every entry carries an `sshHost` written into the settings. The key needs Claude Desktop v3.6556.0 or later on macOS or Linux, or v4.16336.0 or later on Windows, and you must be signed in with a Claude account.